**Sign-in when the keychain or secure storage can't be opened**

Sign-in to Claude Desktop changed in v20.12914.0 (2026-12-31) for third-party (3P) deployments where a Mac's keychain or Windows' secure storage can't be opened. It now worked until the user quit Claude. Until then, some features didn't work, work over SSH could end, and the built-in browser lacked its saved sign-ins. Mac users were advised to try Restart Claude first, because the keychain may then open.